**Worked example: reading Zoom's Daily Usage Report**

Suppose a developer wants to see day-by-day Zoom activity for January 2024. The REST API Reports reference in the partner-built Zoom plugin (GitHub repository anthropics/knowledge-work-plugins) describes the pieces needed.

Permission comes first. According to the reference, viewing reports through the Zoom REST API requires the scope `report:read`.

The request itself goes to the Daily Usage Report endpoint:

```bash
GET /report/daily
```

Both query parameters, `year` and `month`, must be supplied, since the reference lists each one as required. The developer therefore sends the year and the month of interest together; neither can be omitted.

The reference then shows an example response, whose values are sample data:

```json
{
  "dates": [
    {
      "date": "2024-01-15",
      "new_users": 5,
      "meetings": 25,
      "participants": 150,
      "meeting_minutes": 3600
    }
  ]
}
```

At the top level is an array named `dates`. Every entry in it has five fields: `date`, `new_users`, `meetings`, `participants` and `meeting_minutes`. In the sample entry for 2024-01-15, `new_users` is 5, `meetings` is 25, `participants` is 150 and `meeting_minutes` is 3600. Here `participants` holds a single number for the date, not a list of people. These figures illustrate the shape of the response and describe no real Zoom account.